Once a shopper in a furniture store's chat decides to buy, the developer wants to replace the browsing instructions with checkout instructions and add a payment tool, while keeping everything said so far. The chat runs on message threads, the beta Claude Messages API feature (header `message-threads-2026-08-12`) that stores a conversation briefly so later requests carry only new messages.

A running thread can't be given new instructions or tools, because `system` and `tools` are accepted only on the create request. The way to change them is a new thread: send the full conversation from the application's own copy, with the new `system` and `tools` and `"thread": {"type": "create"}`, then continue from that response's `id`.

On some models, Claude Opus 5.6 among them, the change invalidates earlier `thinking` and `redacted_thinking` blocks. Leaving those blocks out avoids a possible 400.